How can you tell the cleanup is finished? An engineer at a solar installer has deleted the keys of a breached Claude connection from Kubernetes and wants proof that nothing remains.

After the Secrets of a compromised MCP tunnel in Claude Enterprise are deleted on Helm, this check should show nothing from the install, apart from renewal pods that stay on Argo CD:

```bash
kubectl -n mcp-tunnel get pods,secrets
```

If a failed setup Job or its pods appear, the engineer removes the Job and its objects:

```bash
kubectl delete job,sa,role,rolebinding,netpol -n mcp-tunnel \
  --field-selector metadata.name=mcp-tunnel-setup
```

On Argo CD, an object can stay even after that. The fix is to remove its `argocd.argoproj.io/hook-finalizer` finalizer, for example with `kubectl edit`. Installs with another name substitute it for `mcp-tunnel` in each command.